**Q: How do I tell the search tool in Claude Managed Agents roughly where the user is? Is passing `"country": "usa"` fine?**

Use `user_location` on the `web_search` entry in the `configs` array of `agent_toolset_20260401`, but change that value. The object has `"type": "approximate"` plus four optional fields: `city`, `region`, `country` and `timezone`. You must supply at least one of the four, so `type` alone isn't enough. `country` is a 2-letter uppercase ISO 3166-1 code, which makes `"US"` correct and `"usa"` wrong. `timezone` is an IANA timezone name.

```json
{
  "type": "web_search",
  "name": "web_search",
  "enabled": true,
  "user_location": { "type": "approximate", "country": "US", "timezone": "America/Los_Angeles" }
}
```

The setting applies to `web_search`, not `web_fetch`.